A service that writes long technical manuals continues responses that were interrupted. Testers report that a paragraph sometimes begins again from its start after a backup model steps in, and that some continued requests are refused with no backup attempt.

The service pairs Resumable Messages with server-side fallback, the Claude API beta (header `server-side-fallback-2026-07-01`) in which the `fallbacks` field retries a safety classifier's refusal on another model. Both reports match how the two features interact.

A fallback model starts the interrupted text over, so the manual builder has to account for the restarted passage when assembling output. And when a request resumes after `max_tokens` or after the server timeout, no fallback runs on it. The service needs its own handling for refusals on those resumed requests.